A head of engineering at a mid-sized software company has a team that already works with Claude every day. She wants a tool for the security of the products her team ships, and she would like one that connects to Claude instead of living in a separate corner.

Pi Security is one option she can look at. It appears as a plugin in the Claude marketplace on claude.com, and its listing describes it as an "Agentic product security platform." The page is at https://claude.com/marketplace/plugins/pi-security. To connect it, she opens that page and uses the "Add to Claude" link, which opens in a new tab. The same page names the tools that the plugin provides, so she can read through them before deciding.